# Code review: a pull request to an `ant apply` project

The repository declares Claude API resources as files and syncs them with the `ant` CLI command `ant apply`. The pull request adds a tool and a vault, renames an environment and adds notes.

**`agents/get_ci_status.json` (new)**

```json
{"type": "custom", "name": "get_ci_status", "description": "Get the CI status of a pull request", "input_schema": {"type": "object", "properties": {"pull_request": {"type": "integer", "description": "Pull request number"}}, "required": ["pull_request"]}}
```

The custom tool definition is fine, but please move it to `agents/tools/get_ci_status.json`. Tool files belong in a subdirectory, because `ant apply` won't insert a file that it would read as an agent too. The agent can then load it like this:

```yaml
tools:
  - ./tools/*.json
```

Each matched file's contents, whether a single tool or a list, land at that position in `tools`. YAML tool files are accepted as well.

**`vault_staging.yaml` (new, repository root, no `type` field)**

`ant apply .` will skip this file. The vault kind is never inferred from a file name, because `vault.yml` is what other tools name their secrets files. Move it into `vaults/` or add `type: vault`, and confirm that everyone runs CLI 1.34.0 or later, which vault files require.

**`environments/cloud.yaml` renamed to `environments/review.yaml`**

This declares a new environment. The old one stays, with a warning, until someone runs with `--prune`, which archives it. Note that `--prune` deletes a skill whose files were removed instead of archiving it.

**`NOTES.md` (new, repository root)**

A directory walk skips this file because it matches no kind rule. Your test command was `ant apply NOTES.md agents/reviewer.md`, though, and a named Markdown file with no inferred kind is treated as an agent. Drop it from the command. An unmatched YAML or JSON file named that way would be an error.